**Questions and Answers: Deadlines and Jurisdictions in Claude's Legal Plugins**

Several plugins described in Anthropic's *Claude for the legal industry* guide deal with dates or with differences among jurisdictions.

*Which plugin tracks leave deadlines?*
Employment Legal does. It is jurisdiction-aware and drafts policies with state supplements, and it also reviews hires and terminations, classifies workers and runs investigations.

*Which one handles the timeline for a data subject access request (DSAR)?*
Privacy Legal drafts DSAR responses with the right statutory timeline. Its other work includes reviewing data processing agreements (DPAs) against the user's playbook, triaging privacy and data protection impact assessments (PIAs and DPIAs), and watching for drift between what policy promises and what practice does.

*What follows comment deadlines on new rules?*
Regulatory Legal tracks comment deadlines and gaps. It watches regulatory feeds, filters them by the user's materiality threshold, diffs new rules against the user's policy library, and drafts proposed policy updates for review.

*Does a teaching clinic get deadline tracking?*
Yes. Legal Clinic includes it alongside client intake, case memos and supervisor review queues. The plugin is built within ABA Formal Op. 512, and supervisors set a pedagogy dial per practice area to control the split of work between plugin and student.

*Is bar preparation sensitive to jurisdiction?*
The Law Student plugin provides bar prep with jurisdiction distinctions, plus case briefing, outlining and IRAC (issue, rule, application, conclusion) grading. Its Socratic drilling won't give the answer, because the point is learning.